**Q: The Zoom CRC scopes come in `:admin` and `:master` versions, so I figured the Contact Center address book scopes do as well. True?**

Not in the granular scopes reference that comes with the Zoom plugin in Anthropic's knowledge-work-plugins repository. It does list Conference Room Connector (CRC) scopes at both levels, as with `crc:read:room:admin` and `crc:read:room:master`. The Contact Center address book scopes, however, appear only with the `:admin` level. They also carry their own prefix, `contact_center`, so a typical one reads `contact_center:read:address_book:admin`. The `:admin`-only listing holds for address books, their units, their contacts and their custom fields.